Pressing Ctrl-C in a Python program that reads `input()` on a worker thread leaves Python waiting for that blocked thread. The client in the 2026-07-28 Model Context Protocol (MCP) client tutorial gets an immediate exit by running `signal.signal(signal.SIGINT, signal.SIG_DFL)` ahead of `asyncio.run(main())`. For a normal finish or an error inside `main()`, the connection is closed and the server subprocess shut down from a `finally` block. The method called there awaits `self.exit_stack.aclose()` on the client's `AsyncExitStack` and is named `cleanup()`.

```python
client = MCPClient()
try:
    await client.connect_to_server(sys.argv[1:])
    ...
finally:
    await client.cleanup()
```

```python
signal.signal(signal.SIGINT, signal.SIG_DFL)
asyncio.run(main())
```